`ZVA_CAMPAIGN_ID` and `ZVA_ENTRY_ID` are the two variables marked optional in the Web Embed Runtime group of the Zoom plugin's virtual-agent skill, published in Anthropic's knowledge-work-plugins repository. `ZVA_CAMPAIGN_ID` is a campaign identifier, used when campaigns are switched programmatically. `ZVA_ENTRY_ID` is an entry ID path, used when campaign mode is not in use. Both relate to embedding Zoom Virtual Agent on the web.